**Two limits of compiled moderation rules**

A deterministic engine doesn't make every verdict free of model judgment, and not every sentence of a written policy can become a rule. Some rules test fields whose values a model judged, such as whether a person looks under 25. Some clauses depend on systems outside the pipeline. The Claude Cookbook guide "Content policy enforcement with Claude" labels the first kind of rule with `uses_llm_fields` and lists the second kind of clause under `uncompilable`, and it advises keeping both limits in plain view.